Settings > Connectors is where a user gives Claude the access required for a company newsletter. The setup consists of finding and enabling three things: the Slack connector, the Google Drive integration and the Gmail integration. Claude needs this access to the user's workspaces in order to create the digest, since it reads across the connected channels to identify which updates are important enough to include.